`SLACK_BOT_TOKEN` and `SLACK_SIGNING_SECRET` are the two Slack values that the claude-quickstarts Managed Agents bridge needs. For the first, open the Slack app's OAuth & Permissions page, add the Bot Token Scopes `app_mentions:read` and `chat:write` (plus `im:history` for DMs), click Install to Workspace, and copy the `xoxb-…` token. For the second, copy the Signing Secret from the app's Basic Information page.